**"Deprecated" makes me nervous. Does it mean we've already lost the ability to bill people who approved nothing but `org:billing_attribution`?**

No. A Linked billing app (beta, part of Claude Platform OAuth) keeps billing those customers as its operator service account, the identity that your back end authenticates as. That is the only way to bill them, because the deprecated scope gives a customer no token of their own.

Billing such a customer stops in two cases: their connection ends, or you turn off operator-only authentication, which leaves only customers' own access tokens able to bill. Before you turn that setting off, have them approve again with `billing:attribution offline_access`. The app first needs `billing:attribution` and **Offline access** turned on, along with a default workspace.